An HR or IT request spanning several systems, or a search through lab notebooks and past studies for new drug discovery avenues, could be handed off by an employee as a whole task. Claude would then work out which internal systems were needed and how to organize the job, using the company's library of MCP integrations, while a human stayed in the loop. Anthropic's case study described this as a prospect under consideration, using Claude's most powerful available models, at Bristol Myers Squibb.